**Why replayed search results can be refused**

Search content produced for one organization is an example of what the Claude API can't decrypt when a request from a different organization replays it. Any request carrying content the API fails to decrypt is rejected, and in a Claude Code session the rejection is a 400 such as `Failed to decrypt web search result content`. The reason lies in the results themselves: they hold encrypted fields readable by the API alone, because they come from the API's hosted web search tool.